**Q: Where's `ArchiveWebhook`? Vaults and environments have an archive action on Claude Platform on AWS, so I put one for webhooks in my policy too.**

Take it out, because no such action exists. Webhooks on Claude Platform on AWS have six AWS IAM actions in the `aws-external-anthropic` namespace, and archiving is not among them:

| Action | Route |
| --- | --- |
| `ListWebhooks` | `GET /v1/webhooks` |
| `GetWebhook` | `GET /v1/webhooks/{id}` |
| `CreateWebhook` | `POST /v1/webhooks` |
| `UpdateWebhook` | `POST /v1/webhooks/{id}` |
| `DeleteWebhook` | `DELETE /v1/webhooks/{id}` |
| `RotateWebhookSecret` | `POST /v1/webhooks/{id}/regenerate_signing_secret` |

Removing a webhook goes through `DeleteWebhook`. The action people tend to overlook is the last one, `RotateWebhookSecret`, which authorizes regenerating the webhook's signing secret.